**Review briefing: two pitfalls with Zoom Team Chat slash commands**

The team-chat skill of the Zoom plugin, a partner-built Claude plugin in Anthropic's knowledge-work-plugins GitHub repository, names two pitfalls for slash commands built on Zoom's Chatbot API. Each attaches to a different point in the command flow that the skill describes.

That flow runs as follows. After `/yourcommand` has been configured in the Chatbot feature settings, a user runs it in Team Chat, and the developer's webhook (the endpoint that receives events) gets `bot_notification` or an equivalent event holding the command text. The app then parses the arguments and answers with a message card.

| | Account pitfall | Parsing pitfall |
|---|---|---|
| Subject | The scope of a command | Where command text is parsed |
| The skill's statement | Commands are account-scoped | Client-side parsing should not be relied on |
| The skill's instruction | Make sure you're testing in the right account | Parse on your server |
| Related point in the flow | Running the command in Team Chat | Parsing args before the message card reply |

The first pitfall is about the test setup. Because a command is scoped to an account, a developer who is trying it out should confirm which account the test is running in.

The second pitfall is about design. A reviewer looking at a chatbot's implementation should find the argument parsing on the developer's server, working from the command text that the webhook event delivered, with no dependence on the client to do that job.